**What Claude's GitHub integration syncs**

Claude's GitHub integration, which adds repository content to chats and projects, syncs files and nothing else. It takes the file names and file contents of a repository on a specific branch. Commit history is not retrieved, pull requests (PRs) are not retrieved, and other repository metadata is left out as well.